A developer building an MCP (Model Context Protocol) server in Python needs some way to check that it works before a complete application exists around it. The Python MCP SDK covers this need with a tool that it already includes: an interface that runs in the browser and shows the server's behavior in real time. That tool is called the MCP Inspector.